**Test plan: proving a Claude API client is append-only**

**System under test.** A chat client that returns thinking blocks to Claude Fable 5.1 (`claude-fable-5-1`), a model with preserved thinking. Such requests get a prefix check. The check fails if `system`, `tools` or an earlier message changed after Claude produced a block, or if a thinking block located between others was dropped or moved.

**Method.** Record consecutive outgoing requests from one conversation and compare them.

| # | Assertion | Habit or failure it targets |
| --- | --- | --- |
| 1 | `system` and `tools` in the last request equal those in the first | Build once per conversation and resend that copy |
| 2 | Each resent assistant turn equals the API's response, empty-text thinking blocks included | Return turns exactly as received |
| 3 | The messages of one request reappear, unchanged and in position, at the start of the next | Updates go at the end and stay there |
| 4 | No thinking block between others is missing or out of order | Omitted or moved blocks |

**Long-conversation scenario.** Run the client until its history-shortening logic fires. That logic trims, collapses or summarizes older turns while keeping the latest ones, so assertion 3 does not hold across that step. Accept the build only if one of two remedies is in place: the API writes the summary, or the kept turns go out with their thinking removed.

**Failure-path scenarios.** A failed check yields a 400 error or no error, depending on the model, and Claude Fable 5.1 is listed as "Possible 400 error." Exercise both paths: one test in which the request is rejected and one in which it goes through without an error. A successful status alone does not count as a pass for assertions 1 to 4.